**Q: Which Claude Platform features end up on my bill once a customer switches from their own key to being billed through my app?**

Three of them: Message Batches, Claude Managed Agents, and billable code execution. Linked billing, which is part of the Claude Platform OAuth beta, runs requests in your organization and charges them to the customer's linked Claude organization, but these features can't bill a customer. After you move someone off their API key, you pay for whatever they use of those three.

One exception is stricter. If Anthropic has limited your organization to billing customers, you can't use these features at all. Check whether your product depends on batches, Managed Agents, or billable code execution before you migrate a customer.